Responses from structured outputs on Claude Mythos Preview and models with version 5.5 or lower differ from those of later models in four respects:

- **Stop reason:** `schema_enforcement_failed` is never returned.
- **Enum values:** capitalization can differ from what the schema specifies.
- **Optional properties:** one listed ahead of a required property can be skipped, even when the input has its value.
- **Streaming:** the output is delivered in smaller pieces.